After asking Claude to build a budget spreadsheet for a school fundraiser, Tom reads the reply saying the work is finished and then starts hunting through menus for the result. He is on an Ultra plan, and his account has the new Claude experience that merges Claude Cowork and chat.

He doesn't need to leave the page. In the merged experience, files that Claude creates appear alongside the conversation in which he asked for them. Claude can produce documents, spreadsheets with working formulas, and presentations that open in PowerPoint, and Tom can download his spreadsheet to use anywhere or ask Claude to keep refining it. The same holds on Pro and Max accounts once they have the new experience, and on Team and Enterprise plans where Chat and Cowork unified is turned on.